**`BetaCodeExecutionToolResultBlockContent` and its param version**

`BetaCodeExecutionToolResultBlockContent` is a union in the Claude beta Messages API, meaning that a value takes one of several types. Its three options are `BetaCodeExecutionToolResultErrorObject`, `BetaCodeExecutionResultBlock` and `BetaEncryptedCodeExecutionResultBlock`. The param version, `BetaCodeExecutionToolResultBlockParamContent`, likewise has three: `BetaCodeExecutionToolResultErrorParam`, `BetaCodeExecutionResultBlockParam` and `BetaEncryptedCodeExecutionResultBlockParam`.

```
BetaCodeExecutionToolResultBlockContent =
  BetaCodeExecutionToolResultErrorObject
  or BetaCodeExecutionResultBlock
  or BetaEncryptedCodeExecutionResultBlock
```